**How do I see tool inputs and token usage while attached to a session?**

*I'm debugging a Managed Agent through `ant beta:sessions connect` and need more than the conversation. And after I scrolled up, the view stopped moving.*

Press Ctrl+O to toggle detail in the terminal view. Expanded, it shows tool inputs and results, token usage, and status events. To have the `ant` CLI begin in that expanded state, pass `--verbose` or `-v`:

```sh
ant beta:sessions connect sesn_011CZkZAtmR3yMPDzynEDxu7 --verbose
```

The frozen view is expected. PgUp and PgDn scroll the transcript, and scrolling up pauses live following. Hit End to resume following the session.